**Q: As a math coach reviewing output from k12-lesson-differentiation, what should I find in every differentiated lesson besides the tiered problems?**

Look for four elements, all required by rule R5 ("Required pedagogical infrastructure") in the math reference of Anthropic's k12-lesson-differentiation skill. One is a formative check, which must be a tiered exit ticket or a mid-lesson prompt; a note to "monitor students" does not qualify. Another is an anchor activity, a standard-aligned task for early finishers. The third is flexible-grouping language in the teacher plan. The fourth is per-level misconception notes, each giving the error pattern, a teacher prompt and a small-group signal. Those notes are sourced from the Learning Commons Knowledge Graph when it is available.